In the `ncr-writeup` skill of Anthropic's Claude for Manufacturing plugin, the escape notification, which tells a customer that a nonconforming part reached them, remains a draft. Nothing customer-facing is to leave without a quality owner approving it, which is the plugin's Chain 2 and Chain 5 approval gate. The skill describes this notification as the most consequential thing the plugin will ever put in front of a person, and states: "Speed is the point; unattended sending is not."